Which setup wins when the timings are indistinguishable? A veterinary clinic's appointment-note formatter on the Claude API has two finalists, and the developer is tempted to take the one whose raw number is a touch lower.

In a measured latency search, where many latency changes are weighed on an eval, the raw number doesn't decide. Configurations that the pre-chosen test for a difference in seconds can't separate are tied. The tie is broken in a fixed order, written down before the first comparison:

1. Higher quality.
2. Lower cost.
3. Fewer changes from the baseline, meaning the current setup.

For the clinic, the finalist that scores better on the eval is chosen. If quality doesn't settle it, the cheaper one wins, and failing that, the one that alters less of what is already running.